# How to ask Claude about profit and expenses with the FreshBooks connector

The FreshBooks connector lets Claude answer plain-language questions about a business's finances, with answers drawn directly from the user's FreshBooks account. Its listing presents it as a way to do without spreadsheets and log-ins.

1. **Find the connector.** Its page in the Claude marketplace is claude.com/marketplace/plugins/freshbooks, which carries an "Add to Claude" link.

2. **Ask about profit for a period.** A question such as "How profitable was my business last quarter?" fits what the listing describes, and last month or the whole year can be asked about in the same way. The listing says that the user gets revenue, expenses and profit broken down, with no need to run a report or search a dashboard.

3. **Break down the costs.** A follow-up such as "Break my expenses down by category" addresses where the money goes. The purpose, according to the listing, is to see what is driving costs and to spot trends before they become problems.

4. **Know which reports the connector covers.** Among its tools are five for accounting reports, named for the profit and loss, balance sheet, general ledger, trial balance and revenue by client reports:

```
accounting-reports__get_profit_and_loss_report
accounting-reports__get_balance_sheet_report
accounting-reports__get_general_ledger_report
accounting-reports__get_trial_balance_report
accounting-reports__get_revenue_by_client_report
```